**Where Claude Code looks for an MCP task's outcome**

The place to report how a long-running task turned out is the reply to `tasks/get`, the status request that Claude Code repeats once per poll interval. If your Model Context Protocol (MCP) server offers the outcome only through a separate result method, a task listing, or a notification, Claude never receives it. The three mechanisms that Claude Code leaves unused are `tasks/result`, `tasks/list`, and `notifications/tasks`.